**Shell variables versus settings-file variables in Claude Code**

A Claude Code environment variable can be set in the shell or in a settings file, and the choice decides how long it lasts. A value set in the shell holds for that terminal session only. A value placed under the `env` key of a `settings.json` file applies every time `claude` runs. Claude Code reads such values straight from the file, so the way `claude` was launched makes no difference to whether they take effect.